**Q: Our shared client attaches `fine-grained-tool-streaming-2025-05-14` to every request. Is that harmless for a computer use agent on Claude Sonnet 5.6?**

It will break that agent. A request to Claude Sonnet 5.6 that combines the `fine-grained-tool-streaming-2025-05-14` beta header with the `computer_toolset_20260801` toolset returns a 400 error. Because Claude Sonnet 5.6 rejects all earlier computer use tool versions, falling back to an older tool doesn't get around the conflict.

Take the header off those requests. The replacement is a per-tool setting: add `eager_input_streaming: true` to each of your user-defined tools, the ones that you write yourself, that needs the streaming behavior the header provided. Tools that don't need it can go without the setting.